**Questions and answers: what the Anthropic SDK for Rust keeps in common with the other Claude SDKs**

The answers come from the shared rules in the CLAUDE.md file of anthropics/anthropic-sdk-rust.

**What does matching the other SDKs cover?**
It includes header semantics, strings that the model can see, and helper shapes. One such shape is an accumulated stream that returns the non-streaming `Message`. Where the SDK has client-side policies, for example the non-streaming `max_tokens`/timeout guard, those are covered as well.

**Which headers carry more than one value?**
`anthropic-beta` and `x-stainless-helper` each hold a list joined by commas.

**Can a contributor give an `x-stainless-helper` value a clearer name?**
No. Telemetry matches on these values and the other SDKs share them. Values are merged into the header through the existing helper.

**Who adds the `anthropic-beta` value for a beta API?**
The SDK adds it. The method for that API includes the value by default, alongside the caller's own betas, and a helper that needs a beta follows the same pattern without asking the caller.

**What can a caller read from an API error?**
Four values are exposed: `error.type`, `error.message`, `error.details` and `error.details.error_code`, the last of which names the specific failure. Every error for an API response exposes them, whatever its class.

**Does `ANTHROPIC_API_KEY` go to a cloud platform?**
A platform client never sends it to the platform's host. The same holds for `ANTHROPIC_AUTH_TOKEN` and for a profile, since all three are first-party credentials.

**What happens with a resource that a platform doesn't serve?**
Either the platform client's type omits it, or it fails with an error explaining that.